**Comparison: the two rendering paths in k12-lesson-differentiation**

Anthropic's `k12-lesson-differentiation` skill can turn a differentiated lesson into documents by either of two routes. Claude chooses between them by checking whether its artifact tool is able to create an artifact from a published type, then reading the tool's type list if so. It takes the first row that applies.

| Situation | File Claude reads |
|---|---|
| Design is in the type list | `rendering/claude-artifact.md` |
| Design isn't listed, or there is no such tool | `rendering/docx.md` |

**What the routes have in common.** Both draw on the same input, a single complete `differentiation.json` that Claude writes as the baseline for the teacher plan and the three tier documents. In the skill's words, that file "fixes WHAT each document carries, not how a page looks." Content is therefore decided in the JSON whichever route is taken.

They also share a rule about failure. Should the documents fail to be made at all, Claude is to tell the teacher so. Quietly falling back to chat is ruled out.

**Where they differ.** The difference shows at revision time. After Claude has edited `differentiation.json`, it carries the change into the documents as its path's file directs. Docs and canvas are updated selectively, touching only the parts and pages whose content changed. Word documents are re-rendered.